# Five misconceptions about Access Transparency when you offer EFS

Access Transparency is a record, in the Compliance API, of Anthropic personnel accessing your data, for everything that the feature covers. The corrections below concern the organization that carries customers' traffic for a company offering Enterprise Frontier Safeguards (EFS). They hold on Claude Platform, Claude Platform on AWS, and Claude Models on Google Cloud (Anthropic managed).

**"The general Access Transparency rules are all I need."** Companies that offer EFS have workspace-level rules, and wherever those differ from the general ones, the workspace-level rules win.

**"Enabling it once covers the organization."** It turns on for one workspace at a time. The remaining workspaces produce no records, unless Access Transparency is already on for your whole organization.

**"I can try it and turn it off again."** Once it turns on for a workspace, it stays on permanently.

**"Registering my bucket starts it."** Registration alone does not. For a new or an existing workspace, these actions do turn it on:

* turning on EFS
* turning off Anthropic Human Review
* attaching a bucket
* attaching a customer-managed key

Anthropic can refuse either attachment, bucket or key, while Human Review is still on.

**"A fresh workspace records from its very first request."** A workspace that you create with EFS on does have Access Transparency on before any request arrives. Being on and recording are different things, though. Recording starts up to 2 hours after Access Transparency turns on, in new workspaces as in old ones, and access within those hours might go unrecorded.